Picking up a colleague's half-finished coverage launch, an analyst needs to know whether the shared folder holds everything required for the final write-up. Step 1 of the Task 5 (Report Assembly) workflow in Anthropic's initiating-coverage skill, from the equity-research plugin in anthropics/financial-services, tells Claude to verify five input files:

- `[Company]_Research_Document_[Date].md` (Task 1)
- `[Company]_Historical_Financials_[Date].xlsx` (Task 1)
- `[Company]_Financial_Model_[Date].xlsx` (Task 2 with Task 3 tabs)
- `[Company]_Valuation_Analysis_[Date].md` (Task 3)
- `[Company]_Charts_[Date].zip` (Task 4)

The check matters because assembly depends on all earlier work: if any of Tasks 1-4 is incomplete, Claude is told to stop and tell the user which tasks must be finished first. The completed report is written as `[Company]_Initiation_Report_[Date].docx`.